**Deleting a Claude project from the Projects page**

The Projects page at claude.ai/projects offers one way to delete a Claude project:

1. Locate the project.
2. Click the three dots ("...") on the upper right corner of the project.
3. Select "Delete" from the menu.
4. Click "Yes, delete" in the pop-up to confirm.

If the project is archived, it has to be unarchived before these steps will work.